**Where new assistant text arrives in a Claude Code display hook**

While a reply streams in an interactive Claude Code session, each call to a MessageDisplay hook delivers only the lines finished since the call before, newline characters included. Only the last batch of a message can end partway through a line. Runs through the Agent SDK or `claude -p` behave differently, handing over the whole message in one call. In both modes the input field that holds this text is `delta`.